A warehouse app lets an agent look up stock levels through a function on the company's C# server. The lookup works, and the developer now needs to hand the answer back. Pasting it into a chat message wouldn't identify which request it answers.

Claude Managed Agents (beta) has an event for this. The output of a custom tool, meaning a tool that your client runs, goes back as `BetaManagedAgentsUserCustomToolResultEventParams`. Set `CustomToolUseID` to the call's ID, put the output in a text block under `Content`, and set `IsError`.

```csharp
string text = RunCustomTool(call.Name, call.Input);
await client.Beta.Sessions.Events.Send(session.ID, new()
{
    Events = [new BetaManagedAgentsUserCustomToolResultEventParams
    {
        CustomToolUseID = call.ID,
        Content = [new BetaManagedAgentsTextBlock { Text = string.IsNullOrEmpty(text) ? "(no output)" : text }],
        IsError = false,
    }],
});
```

`call` is the `BetaManagedAgentsAgentCustomToolUseEvent` from the stream, and `RunCustomTool` is your code. Empty text is replaced with "(no output)". For a failed lookup, set `IsError = true`.